**Signing a user out versus removing a user from an organization**

Signing someone out and taking them out of the organization are two separate operations in the Anthropic TypeScript SDK, and both are in beta. The sign-out is a POST to `/v1/organizations/users/{user_id}/sign_out` whose result is a `BetaOrganizationUser`; its method is `signOut`. The removal is a DELETE on `/v1/organizations/users/{user_id}` whose result is a `UserRemoveResponse`; its method is `remove`. Both live on `client.beta.organization.users` and start with the user ID.

```ts
// sign the user out
client.beta.organization.users.signOut(userID, { ...params })
// take the user out of the organization
client.beta.organization.users.remove(userID)
```